**Q: Debugging a request where I both trimmed an old message and moved to a different Claude model. I figured the API looks for history edits before anything else. Right?**

It's the reverse. For every `thinking` block you replay, the Claude API runs two checks in a fixed order:

1. **Model check:** can the model reading this block read blocks from the model that produced it?
2. **Prefix check:** is the conversation before the block unchanged?

The question about edits comes only after the question about models. The two also fail differently. As of 2026-09-03, a block that the current model cannot read is dropped and not rejected, while the `prefix_mismatch_behavior` setting (`"error"` or `"drop_block"`) governs how edits caught by the prefix check are handled.